**Q: While rebuilding state after a disconnect, I found a tool confirmation in the Managed Agents history that has no `ProcessedAt`. Does it count as that call being answered? Using C#.**

It doesn't. During catch-up, leave out every event that lacks `ProcessedAt`, and don't add it to your set of handled events either. A confirmation that is only queued can still be dropped.

Work out which calls are waiting from the whole history, read with `(await client.Beta.Sessions.Events.List(session.ID)).Paginate()`, and not from a recent slice. Then answer those calls. One caution applies to custom tools: a call whose result failed to send also appears to be waiting, so check your own stored record and never start a call twice.